The Close MCP server enables Claude to do three kinds of work with Close CRM, according to the Close listing in the Claude marketplace: answer questions, summarize information and perform actions in Close. MCP refers to the Model Context Protocol, which the server uses to connect the two products. The listing counts these abilities among the server's core functionality with Claude.